The computer use tool on Claude Platform is the fit for tasks that need a whole desktop. It works through screenshots and coordinates alone. That sets it apart from the browser use tool, which is meant for tasks that stay inside webpages and which also gives Claude a page's structure, including the accessibility tree, elements, forms, and tabs.